A museum exhibitions coordinator has a two-page brief for a spring photography show and an empty project board. She also remembers that last year's show had notes on lighting rentals somewhere, and she would like that background in front of her while she plans.

According to MeisterTask's listing in the Claude marketplace, the MeisterTask MCP server, which connects a MeisterTask workspace to an AI assistant, covers both needs once it is authorized. First, the assistant can plan and structure a project from a brief or goal, creating sections and tasks "in seconds," as the listing puts it. She can share the brief and ask for a project laid out in sections. Second, the assistant can search across tasks, projects, and notes and pull the right context into any conversation, so she can ask it to find the earlier lighting notes.